`The response stopped arriving` in Claude Code means the connection stayed open but delivered no more data, so the streaming idle watchdog aborted it. Before v2.1.222, Claude Code could report this failure on gateway connections reached through `ANTHROPIC_BASE_URL` or `ANTHROPIC_AWS_BASE_URL` while keep-alive pings were still arriving, because it counted only parsed response events there. Upgrading stops those spurious timeouts on those routes. Gateways reached through a provider base URL such as `ANTHROPIC_BEDROCK_BASE_URL` aren't wrapped by the byte watchdog.